**Q: What are the "Prompt notes" for in the single-agent-loop-kit support-desk plan?**

A: They collect what the fold step, where a subagent's work moves into the single loop, will need from each prompt. The plan from the example's `as-tool` run, audited 2026-10-09, names four categories: hard limits that belong in tools, persona to drop, instructions about other agents, and router rules that conflict. Entries cite a file and line. The eligibility rule at `returns.md:15` is a hard limit, the "ACCOUNT AGENT." opener at `account.md:1` is persona, `orders.md:4-5` is an instruction about another agent, and `router.md:17` against `router.md:18` is a conflict.